The lead developer of a fitness-class app has chat, recording and captions on his roadmap. Having finished one feature, he worries that each of the others means learning a fresh way of working with Zoom's Windows library.

According to the Zoom plugin's `video-sdk/windows` skill, one architecture pattern runs through the whole Zoom Video SDK for Windows. It writes the formula as Singleton → Delegate → Subscribe, in three steps:

1. Get the singleton, the SDK object for the feature.
2. Implement the delegate, the class holding the callbacks.
3. Subscribe and use.

The skill claims that a developer who learns these steps can implement any feature, so he can approach each roadmap item the same way. The full explanation is in `concepts/sdk-architecture-pattern.md`, and `concepts/singleton-hierarchy.md` offers a 5-level map for navigating the SDK.